# How to Handle a Cap Increase Request on Claude Enterprise

A spend cap is a ceiling on spend. When a request to raise one arrives, treat it as a reason to investigate and not as something to approve automatically.

**1. Hold the approval.** The question to settle first is whether the extra spend is justified or whether it is a symptom of something else.

**2. Open the analytics dashboard.** It shows adoption and spend trends: spend by model, the top consumers, and where usage is climbing. This is the surface meant for regular spend review.

**3. Go through the levers that set the pace.** A cap only marks the limit. Four other things decide how quickly a group approaches it:
- the default model and the effort level
- organization instructions
- customizations such as skills and Projects
- the habits of members who run agentic work, where Claude takes many steps on its own

**4. Look closely at the default model.** Most members never open the model picker, so most usage runs on the default. The most capable model at a high effort level is the costliest configuration. Switching the default to a mid-range model, for the whole organization or for one role, and capping the effort level that a role can use for routine work moves more spend than most cap changes do.

**5. Decide.** Approve the increase if the review shows the spend is justified. If the review points to a setting instead, such as the most capable model handling routine pull-request summaries, change that setting and leave the cap where it is.